During code review, a contractor defends his Model Context Protocol (MCP) server. It asks users questions at moments unrelated to anything the client sent, and he argues that nothing rejected those messages in testing, so they must be fine.

A lack of errors doesn't settle it. SEP-2260 (created 2026-02-16, Final) states that `roots/list` (shared storage locations), `sampling/createMessage` (LLM assistance) and `elicitation/create` (additional user input) logically **MUST** be associated with a valid client-to-server JSON-RPC Request Id, the identifier of a request the client sent. The proposal acknowledged that the MCP Data Layer did not enforce this at the time. The reviewer asks him to send each question only while the server handles a client request, such as a `tools/call`. Because SEP-2260 doesn't reflect later protocol changes, both consult the current MCP specification for present requirements.